**What rows and years are in the EBITDA bridge table that the value-creation-plan skill uses?**

The EBITDA bridge is the walk from current to target EBITDA, and the `value-creation-plan` skill in Anthropic's anthropics/financial-services repository lays it out as a table with columns for Year 1 through Year 5. The first row is Base EBITDA. Six lever rows follow: organic revenue growth, pricing, add-on M&A, COGS (cost of goods sold) savings, OpEx (operating expense) optimization and technology investment. The table ends with two bolded result rows, Pro Forma EBITDA and Margin. Its cells are blank in the template, and building the bridge is the third step of the skill's six-step workflow.